**Our JSON serializer strips null keys before sending. Could that change what a Claude Managed Agents session override does?**

It could reverse your intent. An `agent_with_overrides` object, which adjusts an agent's configuration for one session in the Claude Managed Agents beta, treats a missing field as "inherit from the referenced agent version" and treats `null` as "clear this field". List fields can also be cleared with an empty array. If your serializer drops `"system": null`, the session keeps the agent's system prompt instead of running without one.

Clearing isn't uniform across fields. It always succeeds for `system` and `skills`. It never does for `model`, where `null` returns a 400 `agent_model_required` error. For `tools` and `mcp_servers` it is conditional: a 400 error comes back if effective `skills` is non-empty (for `tools`) or if an `mcp_toolset` still references one of the agent's servers (for `mcp_servers`).